**PgBouncer is older than 1.26. Can we just install 0.20.0 and deal with the pooler afterward?**

*Self-hosted Claude Managed Agents, PgBouncer in transaction mode.*

No. In transaction mode, release 0.20.0 needs PgBouncer 1.26 or later, and without it agents' sessions can end permanently. Updating PgBouncer first has its own risk, because the old release can stall behind 1.26 or later.

The way through is to leave transaction mode before the upgrade. Either connect the servers directly to the database, or keep PgBouncer and put it in session mode. Schedule the switch for a quiet period, since requests can fail while it happens. All of this applies equally to Azure's built-in PgBouncer.